**Q: Setup for Claude Platform OAuth mentions an "identity provider." Where in Anthropic's systems do I find its signing keys?**

You won't find them there, because the identity provider is never Anthropic. In Claude Platform OAuth, a beta service, the term means a service running in your own infrastructure. It has two jobs: it signs short-lived JWTs for your back end, and it publishes its public keys as a JSON Web Key Set (JWKS).

The JWT that your back end sends to authenticate your OAuth app, called the client assertion, comes from this service, and its `iss` claim is your identity provider's issuer. `auth.claude.com` checks the assertion against the keys registered for that issuer and against your app's settings. This definition applies only to Claude Platform OAuth.